No tool call and no outgoing message mark the moment an agent asks for guidance in Claude Managed Agents (beta; not on Amazon Bedrock, which lacks advisors). The session stream carries neither `agent.tool_use` nor `agent.thread_message_sent` for it, since the agent doesn't send the request; the platform writes the input and starts the thread. What a client usually sees is `session.thread_created`, then `session.thread_status_running`, the advice, `session.thread_status_idle` with `stop_reason: end_turn`, and finally `session.thread_status_terminated`, though the advice may come late. This short-lived, self-terminating thread is the advisor thread, named `anthropic.advisor`.